**Q: Any YAML gotchas when writing `SKILL.md` frontmatter for skills that my MCP server serves to Claude?**

There are four rules to follow in that file's frontmatter:

- **Quote text that YAML can retype.** Write `"yes"`, `"12:30"`, and `"0755"` with the quotes.
- **Leave out YAML anchors.**
- **Keep `---` out of values.**
- **Put a space after `&`**, unless it's inside a word such as `R&D`.

This header follows the ampersand rule in both forms:

```yaml
---
name: pdf
description: Fill & check PDF forms for R&D
---
```

The `frontmatter` object in the skill's `skills/list` entry must have the same fields and values as `SKILL.md`. When you load a skill in Claude Code with `/docs:<skill>` (for a server named `docs`), a failed frontmatter check names the header.